`client.beta.sessions.events.send_` sends events, including user messages, to a Claude Managed Agents session from the Ruby SDK's beta namespace. The trailing underscore is part of the name and avoids shadowing `Kernel#send`. The session ID is the first argument, and `events:` is an array in which a `user.message` event holds its text in `content` blocks.

```ruby
client.beta.sessions.events.send_(
  session.id,
  events: [{
    type: "user.message",
    content: [{type: "text", text: "Review the auth module"}]
  }]
)
```